**Low score on our Claude agent eval. Time to conclude the model can't do the task?**

Not yet. The scaffold, meaning the tools, budgets, retry logic and templates around the model, can cause failures that look like capability gaps from outside. Check for a tool the agent needed but wasn't given, a step budget that is too tight, a retry policy that gives up early, and a template that drops context.

Where practical, change one layer at a time. Hold the model fixed and vary the scaffold, for example by loosening the step budget, or hold the scaffold fixed and vary the model. If scores rise with the same model, the scaffold was limiting the result, and you can attribute it to that layer.